**What a `tool_use` stop reason doesn't promise**

The `tool_use` stop reason tells a Claude API application that it is time to run client tool calls, but under Resumable Messages it doesn't guarantee that the same response contains a `tool_use` block. Resumable Messages is the beta feature (header `resumption-2026-10-08`) that lets one turn span several responses, so the calls may all sit in earlier ones. Build the list of calls to run from every response of the turn, and leave skipped calls off that list.